**The one-turn reminder for quiet Claude Sonnet 5.5 turns**

A one-turn reminder is harness text appended after the latest tool results as a turn-scoped system message (in beta). The harness sends it once several consecutive tool-calling steps, five for example, have given the user neither text nor a progress update:

```text
The user hasn't heard from you in a while: say in a few words what you're doing, then continue.
```

Stop after two or three reminders if silence continues, because Claude Sonnet 5.5 can treat frequent harness text after tool results as possible prompt injection. Keep each reminder in the history of later requests, which leaves the prompt cache and preserved thinking intact.